The `templates/` folder of the prospect-intake skill, in Anthropic's Claude for Financial Advisors plugin, holds a skeleton for each output, such as `templates/prospect-summary-template.md` and `templates/analyst-handoff-template.md`. Claude is told to read an output's template before writing that output and to keep its section headings and line labels as written. Every field must be filled. Where the data wasn't shown on any file provided, Claude marks the field "— not shown on file provided" rather than leaving it blank silently.